Leaving **Custom blocked prompt message** empty doesn't remove the text appended to a denial in Claude Enterprise Inference hooks. This setting holds the wording that follows your AI security server's `deny_reason`, the per-request explanation for a deny, in the error that the end user sees. With nothing configured, a built-in default takes its place and directs the user to their administrators. You can also switch the appended message off, which leaves the `deny_reason` as the only thing shown.